**Giving an agent unrelated capabilities without separate servers (Claude Agent SDK)**

Suppose an application wants Claude to query a database, reach an API gateway and render images. These three jobs have little in common, yet the Claude Agent SDK does not require a server for each. Define every capability as a custom tool, using the `@tool` decorator in Python or `tool()` in TypeScript, and then place them alongside each other in one in-process MCP server. The function that builds that shared server is `create_sdk_mcp_server` in Python and `createSdkMcpServer` in TypeScript, and the server it returns is passed to `query()` through the `mcpServers` option (`mcp_servers` on `ClaudeAgentOptions` in Python).